**Q: Will backing off and retrying clear a 401 when I read flagged messages with the Safety Cases API?**

Retrying later is the remedy for 429 and 503 errors, and a 401 calls for something else. On a message read (a request to read a flagged message), 401 means that your credential is invalid, expired, or revoked. The fix is to get a new credential and send the request with it.

On Claude Platform, the credential to replace is an access token for flagged messages. After you obtain the new one, check your environment as well: if `ANTHROPIC_AUTH_TOKEN` holds an old token, unset it.